Renewal Watcher (anthropics/claude-for-legal) defaults to Ironclad through `IRONCLAD_MCP_URL`, and its README describes how to point it elsewhere. For iManage, set `IMANAGE_MCP_URL` and flip `imanage` to the following in both `agent.yaml` and `subagents/repo-reader.yaml`:

```yaml
default_config: { enabled: true }
```

For a Google Drive folder, rely on `gdrive` and the fallback search path of `repo-reader`, the worker that reads contracts. For a CLM (contract lifecycle management system) without a public MCP, where the README names Agiloft and Conga, wire a custom connector and update the MCP server block.